**Q: I want my Claude Agent SDK agent to work fairly freely, but some checks need to run every single time it uses certain tools. What feature should I look at?**

Use hooks. A hook is a script that executes automatically on an event, such as before (pre) or after (post) a specific tool call. In the Claude Cookbook chief of staff example, the hooks are Python scripts that watch the Bash, Write and Edit tools.

Hooks run deterministically, which suits validation, guardrails such as preventing dangerous operations, and audit trails. The agent keeps enough freedom to achieve its task while the hooks keep its behavior safe. In that example, the scripts live in `.claude/hooks/`, and `.claude/settings.local.json` says when each one is triggered.